**Go-live checklist for an Okta service app that calls the Claude API**

Run through these items before a workload using Workload Identity Federation enters production. In this setup an Okta token is exchanged for an Anthropic access token, and a federation rule's `match` block defines which Okta tokens are accepted.

```json
{
  "name": "okta-pipeline",
  "issuer_id": "fdis_...",
  "match": {
    "subject_prefix": "0oa1b2c3d4e5f6g7h8i9",
    "audience": "https://api.anthropic.com"
  },
  "target": { "type": "service_account", "service_account_id": "svac_..." },
  "workspace_id": "wrkspc_...",
  "oauth_scope": "workspace:developer",
  "token_lifetime_seconds": 600
}
```

1. **The rule belongs to this app alone.** Every Okta service app gets a federation rule of its own. A second app means a second rule, and each `match` block stays as narrow as the use case allows.
2. **The Client ID is complete.** `subject_prefix` holds the app's entire Okta Client ID, `0oa1b2c3d4e5f6g7h8i9` above, and does not end in `*`.
3. **The audience is pinned.** `audience` equals the value set on the Okta authorization server, `https://api.anthropic.com`. Anthropic then turns away tokens that were issued for some other audience.
4. **A test exchange succeeds.** The response contains an `access_token` with the prefix `sk-ant-oat01-`, plus `expires_in`, which is given in seconds.
5. **Long-running shells refresh their token file.** This item applies when the workload uses the `ant` CLI. On each exchange the CLI rereads the file named in `ANTHROPIC_IDENTITY_TOKEN_FILE`, so a timer should write a new Okta token there.